Which connectors, skills and plugins a person works with can become known to others through a session link. If Claude looked up a skill, plugin or connector, its name and description are visible, and if Claude used a connector, its name is visible. This setup information is among the things recipients read when a Claude Code cloud or Remote Control session is shared.